# Review comments on a draft plan for moving from Claude Enterprise to Claude Desktop on 3P

The draft covers a move to Claude Desktop on 3P, the desktop app running inference through a third-party provider. Four lines need changes.

> "Users import once in week one, and new chats will sync after that."

Nothing syncs. The import from claude.ai is a one-time copy. It can be rerun safely, picking up newer chats without duplicates, so schedule a second run on the cutoff date. That date, which we choose, is the last day users can access work in claude.ai, and anything the import doesn't cover must be moved by hand before it.

> "Timeline is set. Retention can be looked at later."

Reverse the order. Anything removed by retention settings or deleted by a user is absent from every export, so check the retention period first. Add a pilot task for the Primary Owner's own history too, since that role doesn't see the personal "Export data" button.

> "Existing Claude Desktop versions are fine."

Every device needs the latest release. Devices moving from an earlier third-party configuration to the Enterprise Admin Console should reach 5.11492.0 or later before the user signs in, because earlier releases migrate fewer items. Session export needs 4.23118.0 or later on both devices.

> "Developers back up and reimport their Claude Code CLI settings."

Drop this step. Each developer's own CLI settings, memory, and local sessions already sit on their computer and need no import. Replace it with a task covering organization-managed settings and skills synced from claude.ai, which work differently.